The Microsoft 365 plugin for Claude supports three kinds of work. Users can search documents across sites and libraries and analyze them, they can review email threads and communications, and they can extract insights from calendar and chat data. These tasks draw on the Microsoft services the plugin connects to, which are SharePoint, OneDrive, Outlook, and Teams.